# How to let Claude read an imported project's folder in Chat (Claude Desktop on 3P)

Claude Desktop on third-party (3P) runs with your organization's own inference provider and can import a copy of your claude.ai conversations and projects. The import puts a folder on each project that it brings over. In Chat, Claude can't read that folder until you add it to the project again. Do this once for every imported project.

1. Go to the **Projects** page and open the imported project's page. If the project's card has a **Folders and tasks** link under it, click the link. If there is no such link, click the card.
2. Click **Add** next to **Folder**. If the menu shows **Choose a folder**, select it. Before Claude Desktop 19.9903.0, the **+** next to **Context** does what **Add** does.
3. Find the project's folder under **Recent**. It is dimmed and can't be selected. Note the path shown under its name.
4. Select **Choose a different folder**, go to that path in the folder dialog, and select the folder.
5. Start a new conversation in the project. Claude can read the folder's files in that new conversation.

**A second import is no substitute for these steps.** Importing the project again doesn't make its folder readable. You might also delete the project, or remove the import under **Import history** in **Settings > Import & export**, and then import from claude.ai again. The new project then uses the same folder as before, and you have to add that folder to the new project with the steps above.

Your administrator can also limit which folders Claude reads.